Two things puzzle Diego, a data engineer. The Claude conversation he's typing into in another terminal window is missing from his overview of running jobs. And a large migration job that handed pieces of its work to helpers occupies just one line.

Both are how agent view works in Claude Code. Agent view, in research preview and opened with `claude agents`, lists background sessions. An interactive session open in another terminal doesn't appear until it is backgrounded. Diego can run `/bg` inside that session, or press `←` on an empty prompt, and it keeps running and gains a row. In a fresh session with no messages, `/bg` asks for a message first, while `←` works right away.

The helpers are different: subagents and teammates that a session spawns aren't listed as separate rows.